**Seeing who sent a message that awaits approval**

Before Claude Code v2.1.257, a background session that held a cross-session message for approval gave little clue in agent view (`claude agents`, research preview). Its row joined the `Needs input` group with the old status text unchanged, identifying neither the message nor who had sent it. Version 2.1.257 put the sender on the row in two forms: an address, and a name that is only what the sender claims. The status text that accompanies these details reads `approve message from`.